`createParamsBuilder`, a beta `MessageCreateParams.Builder` in the Anthropic Java SDK, grows by two messages on each pass of a manual tool-use loop. First comes `addMessage(response)`, which appends Claude's response unchanged, thinking blocks included. Second comes `addUserMessageOfContentBlockParams(toolResults)`, which appends one user message containing one `tool_result` block for every `tool_use` block, that is, for every tool call. The request is rebuilt and sent only after both are in place.

```java
// response is a BetaMessage; toolResults is a List<BetaContentBlockParam>
createParamsBuilder
    .addMessage(response)
    .addUserMessageOfContentBlockParams(toolResults);

response = client.beta().messages().create(createParamsBuilder.build());
```